When `agent_id` and `started_by_user` are both `null` on an entry from the Claude Enterprise Compliance API's remote session list, a person owns that session, since an owner is either a user or an agent and never both. A parser should allow for a missing email: `email_address` is `null` once that person has stopped being a member of an organization the Compliance Access Key can read. The email and the owner's `id` are found in the `user` field.